**I report one median latency number for our Claude-powered agent. Isn't that enough?**

One number shows only the typical case. The Claude Cookbook's latency optimization notebook tracks two percentiles. The median, called p50, is the time within which half of all tasks finish. The second, p90, is the time within which 90% of tasks finish. The first describes the typical user experience, and the second describes the slow one.

Keeping both matters because a latency lever can move one more than the other. If you watch p50 alone, you can't see whether a change helped or hurt the slower tasks. Record the duration of every task in your eval and report p50 and p90 side by side for each configuration.